If an eval runner never emits a performance field, the claude-api skill's full eval viewer still shows the column, filled with `0` or `$0.000`. Likewise, an absent formatter leaves the Summary chart with an overlong number on its y-axis, for example `6.838607594936709`. Both gaps can be spotted by opening `report.html` before handover and looking at two places: the perf columns and the y-axis ticks.